Bus-delay reports from a transit analytics agent on `claude-sonnet-5-6` keep coming back shorter than planned. Claude writes little at each step, but the timetable query the client runs for it returns long tables. The developer had assumed that data supplied by the client was free.

It is not free under task budgets (beta, header `task-budgets-2026-03-13`), the feature that gives Claude an advisory token countdown for an agentic loop. A tool result is new content to Claude, so it is deducted when it first arrives. In Anthropic's security-audit example, a 2,800-token `npm audit` result and a 1,200-token grep result both came off the budget. A message like this one counts in the same way:

```json
{
  "role": "user",
  "content": [
    { "type": "tool_result", "tool_use_id": "toolu_01", "content": "<timetable query output>" }
  ]
}
```

Size `total` with tool output included. A budget clearly too small for the work can make Claude scope the task down or stop early.